# Worked Example: The Moments Before a Session's First Turn

A chat interface built on the TypeScript Agent SDK wants to fill its menus as soon as a session exists. It calls `initializationResult()`, which returns `SDKControlInitializeResponse`.

```typescript
// q is the Query returned by query()
const init = await q.initializationResult();
console.log(init.commands, init.agents, init.models, init.account);
console.log(init.output_style, init.available_output_styles);
```

Those six fields are the required ones: `SlashCommand[]`, `AgentInfo[]`, `ModelInfo[]`, `AccountInfo`, a string and a string array. The type marks `fast_mode_state`, `fast_mode_disabled_reason`, `hooks_applied`, `sdk_mcp_manifests_parked` and `claude_code_version` as optional.

While logging the object, the developer notices `sdk_mcp_manifests_parked`, a record whose values can be `"parked"`, `"already_connected"`, `"protocol_version_mismatch"`, `"malformed"` or `"not_honoured"`. No code is needed for it. Along with `sdkMcpServerManifests` on the request, it supports in-process SDK MCP servers made with `createSdkMcpServer()`, and applications don't set or read either one.

Next the developer looks for `pending_permission_requests` on `init` and doesn't find it. That array lives on the control-response wrapper of a successful `initialize`, not in the payload. Its entries are full `{ type: "control_request", request_id, request }` messages for permission requests this Claude Code process issued and hasn't resolved. The SDK reads the array and dispatches each entry to `canUseTool`, just as `reinitialize()` redelivers after a transport gap. Because an entry can duplicate a request received before a dropped connection, the developer makes the callback idempotent for repeated request IDs.

Finally, a user presses Stop very early, and the app calls `interrupt()` before the first turn has started. Claude Code aborts that turn as soon as it starts. On Claude Code v2.1.205 or later the receipt's `still_queued` lists pending message UUIDs, and the listed messages in the aborted turn get no response.